Companion packages are the Anthropic libraries used alongside the core SDK for platforms such as Bedrock, Vertex, Foundry, AWS and Google Cloud. In a move to Claude API version `2026-10-21` they are upgraded together with the core SDK:

- TypeScript: companions such as `@anthropic-ai/vertex-sdk` go to v1, with `@anthropic-ai/sdk` 1.0.0.
- C#: companions such as `Anthropic.Foundry` go to 1.0.0, with `Anthropic` 13.0.0.
- Java: companions such as `anthropic-java-aws` go to 3.0.0, with `anthropic-java` 3.0.0.

Amazon Bedrock calls to models numbered 4.6 or lower stay on today's SDK version.